# Design note: approvals when the reviewer is away

**Context.** A maintenance agent built on the TypeScript Claude Agent SDK runs in two settings. During the day an engineer watches it and answers prompts quickly. Overnight it runs as a short-lived job, and a decision might not arrive until morning.

**Constraint.** In the Claude Agent SDK, a tool call that needs approval or an answer is held until the `canUseTool` callback returns. A callback that waits all night therefore needs a process that stays up all night, which the overnight job cannot do.

**Daytime design.** The callback prompts the engineer and replies directly. `askUser` stands for the application's own prompt UI.

```typescript
canUseTool: async (toolName, input) => {
  if (await askUser(`Allow ${toolName}?`)) {
    return { behavior: "allow", updatedInput: input };
  }
  return { behavior: "deny", message: "User denied this action" };
}
```

An allow result makes the tool execute with `updatedInput`, which may be the original input or an edited copy. A deny result blocks execution and passes the message to Claude. So that the engineer notices a prompt while working elsewhere, the design adds a `PermissionRequest` hook, the SDK's way of sending an external notification when a tool call is waiting for approval.

**Overnight design.** The job registers a `PreToolUse` hook that returns the `defer` decision instead of blocking in the callback. This is the pattern for users who may respond later than the process can reasonably keep running. The job watches for the turn to end with the stop reason `tool_deferred`, and only then exits. A later process resumes the work from the persisted session.